**How far the HIPAA and ZDR status of GitHub access reaches**

Setting up an agent for GitHub work involves an agent definition, an environment and a session that mounts the repository. The data-handling terms of this Claude Managed Agents beta feature cover all three kinds of resource. HIPAA eligibility is not available, and neither is zero data retention (ZDR), apart from self-hosted Managed Agents under Legacy ZDR. The endpoints these terms apply to are `/v1/agents`, `/v1/environments` and `/v1/sessions`.